`ant profile activate default` and `ant auth logout --all` are the `ant` CLI commands for undoing the profile change after admin work with the Claude Platform Admin API. The first switches back when `default` was the previously active profile. The second suits a user with no other profile: it revokes the tokens on the server and removes every profile and credential. Environment changes are separate. Close the admin shell, or unset `ANTHROPIC_AUTH_TOKEN` and set `ANTHROPIC_API_KEY` again if you use it.